A reply from Claude Opus 5.6 to "Hello, Claude" contains fields like these:

```json
{
  "type": "message",
  "role": "assistant",
  "content": [{"type": "text", "text": "Hello!"}],
  "stop_reason": "end_turn",
  "usage": {"input_tokens": 12, "output_tokens": 6}
}
```

The answer sits in an array of blocks under `content`, and `usage` counts the input and output tokens. In the request, `content` is more flexible, since either a string or an array of blocks is valid. The Python SDK produces such a reply through the Messages API method `messages.create`:

```python
import anthropic

message = anthropic.Anthropic().messages.create(
    model="claude-opus-5-6",
    max_tokens=1024,
    messages=[{"role": "user", "content": "Hello, Claude"}],
)
```